The `research-start` skill in Anthropic's legal-clinic plugin explains why it exists. It says the initial phase of legal research, meaning figuring out what to research, finding the right statute and understanding the framework, "is often the most time-consuming and least educational part", and that students spend hours finding the starting point before the actual research can begin. The skill supplies that starting point with a warning: "None of it is verified. None of it is authoritative. All of it is a lead for the student to run down."